A volunteer maintaining a food bank's Ruby tools has pasted her API key straight into a script, and she would also like the connection to Claude set up only when something first needs it. The Ruby client in the Model Context Protocol (MCP) tutorial "Build an MCP client" (docs version 2026-07-28) covers both wishes. It uses the `dotenv` gem to load environment variables from a `.env` file, which belongs in `.gitignore` so the key stays secure. The `MCPClient` class starts with nil references, and the `anthropic_client` method builds the Anthropic Ruby SDK client lazily, on first use, then reuses it.

```ruby
require "anthropic"
require "dotenv/load"

class MCPClient
  def initialize
    @mcp_client = nil
    @transport = nil
    @anthropic_client = nil
  end

  private

  def anthropic_client
    @anthropic_client ||= Anthropic::Client.new(api_key: ENV["ANTHROPIC_API_KEY"])
  end
end
```